Retiring a management key in a Claude Enterprise organization takes a deliberate deletion, since the key doesn't expire. After your program is running successfully on the new key, go to claude.ai, open **Organization settings**, and choose **API**. The direct address is https://claude.ai/admin-settings/api-access. This is the API settings page, the place to delete an Enterprise Admin API key. Keys under Centralized Management, which work across all organizations under a parent organization, are deleted on the API keys page of admin.claude.com.